**Chart review in primary care and Elation Health's Clinical Insights**

An electronic health record (EHR) is the software in which a practice keeps its patients' charts. Elation Health makes a clinical EHR and billing platform for primary care. More than 46,000 clinical users rely on it while caring for 24 million patients in 50 states. Its AI-native products are built for independent practices, direct primary care and concierge clinics, and enterprises led by primary care.

Chart review is the work a clinician does to understand a patient's history. Before each visit, the clinician reads a dense chart that spans time and pieces together notes, labs, vitals, medications and problem lists until the patient's health story is clear. For a complex patient whose several conditions have been managed over years, this preparation uses time that could otherwise go to care.

Clinical Insights is the Elation feature aimed at that burden. Kyna Fong, CEO and Co-Founder of Elation Health, said it was built for the hardest part of chart review in primary care, which she named as pre-visit prep and in-visit review, "when clinicians need instant clarity on what's changed and why it matters."

According to Anthropic's customer story on Elation Health, Claude Haiku 4.5 now exclusively powers the feature. It produces cited summaries that the clinician controls, shown directly inside Elation's EHR. Ahead of a visit, a clinician can click a customizable button such as "Summarize last three visits" or "search for a condition." Claude Haiku 4.5 then draws together recent assessments, treatment changes, lab trends, vitals and follow-ups into a short summary, with citations that lead back to the notes, labs and problem list entries beneath it.